**Breakdown-diagnosis in Claude for Manufacturing: anything beyond the ranked causes?**

There are two further outputs and a second mode. After ranking the likely causes of a failure, this skill in Anthropic's Claude for Manufacturing plugin drafts the change to the PM (preventive maintenance) interval that would stop the failure recurring. It also emits a downtime record for the next production report. The interval change, like the rest of the output, is a draft that the technician applies.

The second mode is batch mode, which looks past the single broken machine and ranks bad actors across every asset. The skill's description lists "which machines are hurting us most" among the requests it is meant to handle.